Glass is Ramp's internal home base for non-technical staff, the place where they interact with the coding agent daily. Staff Software Engineer Austin Ray described it that way in "Building for the model that doesn't exist yet," an interview in Anthropic's "Office Hours with Boris Cherny" series. Ray said Ramp has believed since the beginning that everybody should have access to this power. He added a condition: people have to be met where they are. Non-technical staff don't want to be looking at code, technical detail is not going to help them go faster, and some things need to be set up ahead of time.